Time to first token on a Claude API request equals a floor plus a reading time. The floor depends on which model handles the request. The reading time covers whatever part of the prompt is not cached, since that part must be read before the response starts. Caching therefore acts on the second component only. It is not a sure improvement for latency, because the gain in seconds can be too small to see, and a measurement on the actual workload has to show it.